**Q: What do I actually receive from the Zoom Meeting SDK compared with RTMS?**

The partner-built Zoom plugin for Claude separates the two in its guide "Retrieve Meeting Details and Subscribe to Events". The Meeting SDK, which is client-side and reports on the meeting you have joined, provides in-meeting events: `onUserJoin`, `onActiveSpeaker`, `onUserUpdate` and `onReceiveChatMsg`. RTMS provides real-time media over a WebSocket, which the guide describes as participant events plus audio/video streams and transcripts. Both are meeting-specific. The guide matches the SDK's events to in-meeting UI and participant views, and matches RTMS to AI transcription and recording bots.